"Set an alarm for 7 AM tomorrow" works well because it names the action, the day, and the half of the day; a repeating alarm should also list its recurring days. Messages and events benefit in the same way from named recipients, dates, times, and durations, and telling a timer's purpose helps it get a label. Whatever is drafted should be checked in the app that receives it before it is sent or saved. These habits get the most out of Claude for Android's connection to messaging, email, calendar, and Clock apps.